**Refusing a tool call from the command line**

Blocking a tool call that an agent is waiting to make takes one POST to the session's events path in the Claude Managed Agents beta. In this cURL example the waiting tool-use event has the `id` `sevt_abc123`, and the four common headers are written out in full:

```bash
curl -X POST https://api.anthropic.com/v1/sessions/$SESSION_ID/events \
  -H "Content-Type: application/json" \
  -H "x-api-key: $ANTHROPIC_API_KEY" \
  -H "anthropic-version: 2026-10-21" \
  -H "anthropic-beta: managed-agents-2026-04-01" \
  -d '{
    "events": [
      {
        "type": "user.tool_confirmation",
        "tool_use_id": "sevt_abc123",
        "result": "deny"
      }
    ]
  }'
```

The refusal is expressed by the `deny` value of `result` on `user.tool_confirmation`.